The where-things-stand component of Meeting Memory by Grain, a Claude marketplace plugin, reconstructs current state from Grain meetings over time. According to the plugin's listing, it is meant for cases such as a user asking where things stand or what the latest is on an account, project, topic or person. It also applies when the user wants to catch up after time away.